The owner of a small cycling apparel shop notices two kinds of messages piling up. Some shoppers ask about paying or about a jersey in another color before they buy; others have already bought and want to know about delivery or getting their money back. He would like help with both.

According to its Claude marketplace listing, the Shopify Customer Support by Chatway plugin covers each side. For shoppers who haven't bought yet, it identifies sales opportunities and questions about Shop Pay, discounts and product variants. For existing buyers, it drafts personalized replies to order, shipping, tracking and refund requests. The listing adds that the plugin works with Chatway conversations without direct access to live orders, so it does not look up his live order records.